**How do I get Claude Science to use my laptop rather than the cloud? I've looked around and I'm not sure where the setting lives.**

The setting is in the Claude desktop app, which you can get at claude.com/download.

1. Open the Claude desktop app.
2. Go to **Science** in the sidebar. If your sidebar doesn't show **Science**, look in **Settings > Capabilities**.
3. Under **Your computer**, turn on **Let Claude Science run code on this computer**.

This works on a Mac, a Linux computer, or a Windows PC. Intel Macs need desktop app version 19.9903 or later, and Windows on Arm PCs need 19.17116 or later. Should the switch not appear, update the app. Running on your own computer is best for keeping data loaded longer.